**The `jwks` attribute of a federation issuer**

`jwks` is an attribute on each issuer returned by the `anthropic_federation_issuers` data source in the Anthropic Terraform provider. It describes how signing keys are obtained for signature verification. Its nested schema, `items.jwks`, is made of three read-only attributes, named `discovery`, `explicit_url` and `inline`, and each of those has a nested schema of its own.